Some founders' Claude Managed Agents produce results that want charts. Others would be served by a viewer that fetches outputs and verdicts through the Files/Sessions API, or by simple controls for starting a run, steering it and answering its confirmations. Claude Code can build a page or small app for any of these needs in a later, follow-up session. The `wrap-up` skill in the anthropics/launch-your-agent repository calls this upgrade a "generated interface" and proposes it only where it fits the agent's real use.